**A path check can pass while looking at the wrong disk**

Validating a path only helps if the check looks at the filesystem the browser really uses. With a browser reached at a DevTools URL or running in a separate container, that is the browser's own filesystem, while the built-in check looks at the SDK process's. Recognizing the situation falls to you, because the Claude SDK can't tell a remote browser from a local one. The class with this limit in the beta browser toolset is `BetaLocalFilePolicy` in Python, `BetaNodeFilePolicy` in TypeScript.